`defer_loading: true` can't be set on every entry in the `tools` array of a Claude API request. The flag keeps a tool out of context until the tool search tool discovers it. Applying it to all tools, the search tool included, produces a 400 `invalid_request_error` reading "At least one tool must have defer_loading=false. All tools cannot be deferred." Removing the flag from the tool search tool fixes the request:

```json
{
  "type": "tool_search_tool_regex_20251119",
  "name": "tool_search_tool_regex"
}
```